Before writing any display code, a developer of a Claude-based data-plotting assistant sketches a gallery page so reviewers can see the charts each test case produced. Some cases also start from an uploaded image.

That gallery is unnecessary in the claude-api skill's eval workflow. For cases that consume or produce artifacts (input PDFs or images, computer-use screenshots, generated HTML, SVG or plots, files the model wrote), the runner only fills an `attachments` slot, and the full viewer, `build-report.mjs`, supplies prebuilt rendering. One condition matters: the full viewer is not extracted with the skill, so it is usually absent. The lite report from `build-report-lite.mjs` renders none of these artifacts. It links each trace file, and the reviewer opens the paths in `ref` directly. For that reason every `ref` stays relative to the flow root, `.claude/hillclimb/<flow>/`, with either report.